How many connectors does it take to run the bond, FX, curve, option and macro workflows of the LSEG Financial Analytics Plugin? Only one. All of the tools come from one Model Context Protocol (MCP) server that provides analytics from London Stock Exchange Group (LSEG), and nothing further has to be connected. The plugin is partner-built and lives in Anthropic's GitHub repository `anthropics/financial-services`. The server it connects to is called the LFA MCP Server.